Reading traffic logs for a travel-planning client, a QA tester sees a Model Context Protocol (MCP) tool call that asked for background processing but got a question back with no task ID. He suspects a server bug.

This is the ephemeral-to-persistent switch in Multi Round-Trip Requests (MCP proposal SEP-2322, Final, created 2026-02-03), where a tool gathers input statelessly before it creates a task. The expected order is:

1. The client sends the tool call with task metadata.
2. The server replies with `inputRequests`, which terminates that original request.
3. The client sends a new, completely independent tool call carrying `inputResponses` and the task metadata.
4. The server returns a task ID and processes the request in the background.

From then on, all interaction goes through the Tasks API. The proposal is a historical record, so his test expectations should also be compared with the current MCP specification.